How early should a game-mod changelog assistant on Claude Haiku 5.5 fold its old turns into a summary? Its developer has already moved that point down to 90,000 tokens and wonders whether pushing it as low as possible would cut the bill sharply again.

The setting is the trigger for compaction at a token threshold on the Messages API. Its default is 150,000 tokens and its lowest allowed value is 50,000. In Anthropic's October 21, 2026 test on Claude Haiku 5.5, a request cost $0.00605 USD at the default, $0.00181 USD at 90,000, and $0.00166 USD at 50,000. These figures span the request after the first compaction through the last compaction.

The large saving came from the step down to 90,000, which the developer has already taken. Going on to 50,000 saved only $0.00015 USD more per request in that test.